**Review and verification compared in the Harness Loop plugin**

The last two stages of Harness Loop by Thinh Le, a five-stage plugin for AI coding agents in the Claude marketplace, both examine work that has been implemented. They differ in timing, in what they read and in what they produce.

| | Stage 4: review | Stage 5: verify |
|---|---|---|
| Skill | harness-review | harness-verify |
| Owning agent | reviewer | verifier |
| When | After implementation, before verification | After review, and per slice as slices land |
| What is read | The change set | Every seam, from both sides |
| Result | Findings, reported and triaged | A single verdict |

At stage 4, the harness-review skill reads the change set for four things: correctness, contract fidelity, duplication and convention drift. It then reports its findings and triages them. The reviewer agent looks for the same four and adds a fifth, guardrail breaches.

Stage 5 turns to seams, the points where a producer and a consumer meet. The harness-verify skill cross-reads each seam from both sides and runs the project's own checks, and it finishes with one verdict. The verifier agent reads producer and consumer in the same pass and runs the checks that the project has recorded. The plugin's listing marks the verifier as read-only.

Timing is the clearest practical difference. Review has one stated position in the loop, between implementation and verification. Verification has two, since it comes after review and is also used slice by slice while the slices of an implementation are landing.